**A one-sentence starting point for an AWS coding prompt**

One instruction line followed by the task text is all that the first attempt at an AWS code-writing prompt contains. Python's f-string syntax fills in whichever task is being tested:

```python
prompt = f"""
Please provide a solution to the following task:
{task}
"""
```

Claude Academy's "Building with the Claude API" course labels this template version 1 (Prompt v1) and uses it as the starting prompt for its Claude API prompt evaluation workflow.